There is no need to choose between built-in tools and MCP tools for a Claude Managed Agents (beta) agent. A single definition on `claude-opus-5-6` lists `agent_toolset_20260401` and `mcp_toolset` side by side in `tools`, a top-level field like `name`, `model` and `mcp_servers`. This cURL call keeps both web tools off, which is right unless the job needs the web. Because the built-in toolset's policy is `auto`, a call may pause for approval: deny it on unattended runs, and do not allow every paused call.

```bash
curl -X POST https://api.anthropic.com/v1/agents \
  -H "Content-Type: application/json" \
  -H "x-api-key: $ANTHROPIC_API_KEY" \
  -H "anthropic-version: 2026-10-21" \
  -H "anthropic-beta: managed-agents-2026-04-01" \
  -d '{
    "name": "MCP Agent",
    "model": "claude-opus-5-6",
    "mcp_servers": [
      { "type": "url", "name": "my-tools", "url": "https://my-mcp-server.example.com/sse" }
    ],
    "tools": [
      {
        "type": "agent_toolset_20260401",
        "default_config": { "permission_policy": { "type": "auto" } },
        "configs": [
          { "name": "web_fetch", "enabled": false },
          { "name": "web_search", "enabled": false }
        ]
      },
      { "type": "mcp_toolset", "mcp_server_name": "my-tools" }
    ]
  }'
```